**With SSO turned on, every agent token from self-hosted Claude Managed Agents names the caller, so a per-user rule in my MCP gateway is safe. Correct?**

Single sign-on does not guarantee that claim. `actor_sub` names the caller that created the session, and tokens such as these can arrive without it:

- the token for a tool listing
- the token for a call made by a subagent
- any token in a session that was created with the server API key

These are examples of where the claim can be absent, so handle its absence explicitly. When one of your gateway's rules depends on who the caller is, refuse a tool call whose token has no `actor_sub`.